A veterinary clinic's appointment assistant on Claude Opus 5.5 sometimes loses its earlier reasoning mid-chat, and its developer has pages of replay output but no headline result.

The cause is the Claude API's preserved-thinking check: each `thinking` block's `signature` records the `system` prompt, `tools` and messages before it, and editing any of them later invalidates the block. Replaying saved conversations with `drop_block`, which drops invalid blocks instead of failing the request, boils down to two numbers.

The first is the share of conversations that have a first break. It is the baseline for the migration. The second is each conversation's first-break turn, reported by the replay script `drop_block_probe.py` as `first_break_turn`. The developer compares that turn against the assistant's code to find what edits the history there. Both numbers mean something only if the saved conversations actually replay thinking blocks.